**Q: IAM permissions for the Claude Agent SDK's S3 session store?**

The reference S3 `SessionStore` adapter for the TypeScript SDK, which saves session transcripts to a bucket, needs four actions on the bucket or prefix it uses:

- `s3:PutObject`
- `s3:GetObject`
- `s3:ListBucket`
- `s3:DeleteObject`

Granting `s3:DeleteObject` doesn't give you automatic cleanup. The SDK removes data from a store only when you call `deleteSession()` and the store implements `delete()`, so consider S3 lifecycle policies for retention. The adapter is example code that you copy from the `anthropics/claude-agent-sdk-typescript` repository, and it is not maintained as production code.